**`dir/**` patterns in a Claude Code hook's `if` condition**

A `dir/**` pattern in the `if` filter of a Claude Code hook handler is anchored to the working directory when it applies to a file tool. `"Edit(src/**)"` therefore matches only the `src` directory located in the working directory, along with the files beneath it. A nested directory that happens to be named `src` isn't covered. Prefixing the name with `**/` removes the anchor, so `"Edit(**/src/**)"` matches a directory named `src` at any depth.